**Q: My Managed Agents agent is meant to be a general helper, so I was going to give it web access just in case. More tools can't hurt, right?**

Leave web access off for that agent. The Claude Managed Agents toolset, `agent_toolset_20260401`, includes two web tools, `web_fetch` and `web_search`. Set `enabled` to true on them only when the job as described needs the web. A general-purpose or open-ended job keeps both off. In the Anthropic Python SDK, the entry in the `tools` list of `client.beta.agents.create` looks like this:

```python
toolset = {
    "type": "agent_toolset_20260401",
    "default_config": {"enabled": True, "permission_policy": {"type": "auto"}},
    "configs": [
        {"name": "web_fetch", "enabled": False},
        {"name": "web_search", "enabled": False},
    ],
}
```

If you build the agent for someone else, tell them how to switch a web tool on: change its `enabled` value to `True`.